Someone on a medical transcription vendor's team argues that a signed healthcare contract with Anthropic should unlock stronger safeguards for the Claude organization that handles patient notes. If not, they suggest, the workload could move to a cloud provider.

Neither idea works for Enterprise Frontier Safeguards (EFS), which is in beta. On Claude Platform, accepting the terms grants EFS access only to organizations that don't process protected health information (PHI). The contract in question, a Business Associate Agreement (BAA) with Anthropic, leaves that condition exactly as it is, so the patient-notes organization stays ineligible.

Moving clouds doesn't help a BAA holder either. With a BAA, EFS is not currently available on Claude Models on Google Cloud (Google managed) or on Amazon Bedrock. On Claude Platform, the team can get EFS by accepting terms only in an organization that processes no PHI.